Similarly named service accounts can pick up Claude API access by accident. In Idira Secure Workload Access, the SPIFFE ID of a workload under `my-service-account-2` shares its opening characters with one under `my-service-account`, so a Workload Identity Federation rule whose prefix ends `sa/my-service-account*` matches both. Ending it `sa/my-service-account/*` excludes the second account. The field in question is `subject_prefix`, and whenever it finishes with `*`, every workload whose SPIFFE ID begins with the prefix is granted access.